For a short stretch, a Claude Console or Claude Enterprise organization holds two management keys meant for the same program. That is the expected state in the middle of a swap: the successor is made first, and its predecessor is left alone while you move the program across and verify its requests. Removal comes last. This create-first, delete-last order is how an Admin API key is replaced.